**Moving my httpx script from an API key to an OAuth token. I just paste the token where the key was, right?**

No, the header has to change too. The Claude API takes an API key in `x-api-key`, while an OAuth token, like the one the Anthropic CLI (`ant`) issues at login, belongs in `Authorization: Bearer`. In your httpx code, drop the `x-api-key` header and send `Authorization` with the value `Bearer` followed by the token. The same holds for curl, where the header line becomes:

```sh
-H "Authorization: Bearer $(ant auth print-credentials --access-token)"
```

Here `ant auth print-credentials --access-token` prints the bare token from your profile. Treat the conversion of any raw-HTTP script as a header change, since swapping only the secret leaves the token in the wrong place.